**Let members know they can now tag Claude** is a toggle on the launch step of Claude Tag setup, and it is on by default. With it on, Claude sends each member of the Slack workspace a direct message after launch to help them get started. These DMs don't count toward the organization's usage, and turning the toggle off skips them. An organization that paired a whole Slack Enterprise Grid doesn't get this option: the toggle is hidden, launching sends no DMs, and the admin page has no row for them.